A developer building a competitor-research tool runs long Claude tasks in bulk, using Resumable Messages inside the Message Batches API. The jobs finish on Friday evening, and a script collects them on Monday. Some reports marked as successful turn out to be unfinished.

When a batch uses Resumable Messages, a result of type `succeeded` can be a paused turn, meaning Claude's turn stopped partway and needs to be resumed. The success label alone doesn't show that the report is complete, so each `succeeded` result needs a check for a pause.

Timing matters as well. A paused turn has a resumption token, and that token can expire soon after the batch ends. Waiting out the weekend risks losing it. The tool should poll until the batch's `processing_status` is `ended`, read the results right away, and promptly resume any turn that is paused.